**How do I retire an old Claude Managed Agents environment so nobody starts new sessions on it, without killing the ones in flight?**

Archive it:

```
POST /v1/environments/{id}/archive
```

An archived environment, meaning the reusable container template that sessions are created against, turns read-only. Sessions that already use it carry on, and any new session is barred from referencing it, which is the behavior you're describing.

Be sure before you send the request, because archiving is permanent. It is a terminal state and no unarchive operation exists. Creating a session requires an `environment_id`, so point your session-creation code at a different environment first. Otherwise it will still be naming one that new sessions can't use.